**Q: I shrink screenshots to half size before returning them, and now Claude's clicks land up and to the left of every target. What coordinate system does the computer use toolset use?**

It uses the pixels of the full-display screenshots you return, with the origin at the top left. That applies to every `coordinate`, `start_coordinate` and `region` in `computer_toolset_20260801`, and to the `[x, y]` position you report as text for `cursor_position`, which has empty input.

Since you scale down, scale Claude's values back up before touching the real display. With a half-size screenshot, a click at `[400, 250]` belongs at `[800, 500]`.

Zooming doesn't alter the system. After a `zoom`, coordinates still refer to the full screenshot and are never relative to the zoomed image.